The Programs page of the Claude Console, at platform.claude.com/settings/programs, shows whether an organization has access to Enterprise Frontier Safeguards (EFS), which is in beta. When the organization has access, EFS appears there with a **Configure** button. That access is a prerequisite for customer-owned storage, the feature that keeps a workspace's Sealed Safety Data in a bucket in the customer's cloud account.